Custom Universe, a photo-to-3D-scene engine that placed third at Anthropic's June 2026 Build Day hackathon, was built end to end by Claude Opus 4.8. Opus 4.8 also operated the remote NVIDIA H100 that ran the model throughout the event. The team used Claude to research which models produced the right output and to build the pipeline that brings phone-scanned objects, captured with Apple's RealityKit, into the web app. Their advice to other builders was to use Claude to choose your tools, not just to write the code.